A help desk product uses the Claude API to file incoming tickets under a fixed list of categories. The list is long, and some tool calls arrive with a category such as "login trouble" that appears nowhere in it, so the ticket system rejects them.

The fixed list is an enum, the part of a tool's schema that names the allowed values for a parameter. When Claude passes values outside an enum, the likely cause is either that strict mode (`strict: true` on the tool) is missing or that the enum is too large. Two fixes apply. The developer can shrink the enum, perhaps by merging near-duplicate categories into broader ones. He can also add `input_examples` to the tool, showing calls that use valid choices such as "account_access" or "billing" from his own list.